Searching Claude's prose with a regular expression for anything that looks like a file name is how a translation agency's Python service currently tries to locate the Word documents it requested. The pattern keeps missing.

Documents made by Agent Skills in the Claude Messages API are identified by a `file_id` in structured code execution results, so the service should read those blocks. With the Python SDK, walk `response.content`, keep items of type `bash_code_execution_tool_result`, confirm that the inner content is a `bash_code_execution_result`, and gather the ID from each `bash_code_execution_output` block within it:

```python
def extract_file_ids(response):
    file_ids = []
    for item in response.content:
        if item.type == "bash_code_execution_tool_result":
            content_item = item.content
            if content_item.type == "bash_code_execution_result":
                for file in content_item.content:
                    file_ids.append(file.file_id)
    return file_ids
```

Each collected ID then goes to the Files API, which is required for downloading the document itself.